**A frozen telemetry setup that still changed**

A team using Claude Platform on AWS denied `aws-external-anthropic:Create*`, `Update*` and `Delete*`, expecting its telemetry destinations to stay fixed. A workspace was later added to a destination anyway, because such a policy still allows adding and removing workspaces. Closing every write route under `/v1/organizations/telemetry_destinations` takes six explicit denies. Three mirror the wildcards: `CreateAccountTelemetryDestination`, `UpdateAccountTelemetryDestination` and `DeleteAccountTelemetryDestination`. The remaining three are `TestAccountTelemetryDestination`, `AddTelemetryDestinationWorkspace` and `RemoveTelemetryDestinationWorkspace`.